**Q: Am I right that the Xsolla AI Toolkit covers the server side too, meaning the backend that hears about payments and refunds?**

That's right. The webhooks-impl skill in the Xsolla AI Toolkit plugin for Claude both implements and validates the backend that receives Xsolla webhooks for a headless web shop. These webhooks are server-to-server notifications, sent to your backend. The notifications named in the skill's description include:

- `user_validation`
- `payment` / `order_paid`
- `refund` / `order_canceled`

Deploying the webhooks as part of going live is covered by another skill in the plugin, production, which takes a shop from sandbox to live payments.